One shared `Anthropic\Client` serves every part of a moving company's PHP booking system. The developer now wants dispatchers to watch an agent plan crew assignments as it works, and worries that live updates mean rebuilding that client for the whole application.

Nothing global has to change. With Claude Managed Agents, the PHP SDK accepts a transporter (the HTTP client that carries a call) per request. Build a streaming Guzzle client and pass it only where the session's event stream is opened:

```php
$streamingClient = new GuzzleHttp\Client(['stream' => true]);

$stream = $client->beta->sessions->events->streamStream(
    $session->id,
    requestOptions: ['transporter' => $streamingClient],
);
```

Only `streamStream()` calls take this option. Creating sessions, sending events and listing events continue on the default client. Leaving the option out is the error to avoid, because PHP's default buffered PSR-18 client never returns for this open-ended stream. The methods live in the SDK's `beta` namespace.